`Cross-matter context:` set to `on` in the practice-level CLAUDE.md permits only limited reading across client matters in Anthropic's ai-governance-legal plugin (claude-for-legal repository). The matter-workspace skill says that a skill may then read files across matter folders only when the user explicitly asks it to. Its example request is "compare our position on liability caps across the last five vendor matters". Without a request for a cross-matter view, the default remains to load only the active matter, even though the flag is `on`.